Hyphen or underscore? For plugin content scan reasons on Claude Platform, the answer from December 14, 2026 came down to one request header. Clients sending `ce-plugins-2026-09-01`, which included some SDK and `ant` CLI releases, got hyphens such as `credential-exposure`. Clients leaving it off got underscores such as `credential_exposure`, and had to send a valid `anthropic-version` header. The affected field was `content_scan.reason` in the Plugins API. An upgrade could change which spelling arrived, so review comparisons against this field beforehand.